**Q: We run on Microsoft 365. I assume the Claude for Manufacturing skills will post their reports into Teams and save files back for us automatically?**

No, the skills are written not to count on that. The plugin's artifact style guide calls this the constraint that shapes everything: Microsoft 365 is read-only by default. Write access exists only as an admin opt-in, and Teams has no write path at all. Given those limits, the guide says no skill in Claude for Manufacturing may assume it can post a message or write a file back into M365. The skills produce their deliverables in the conversation instead, and you place them yourself. The one exception, the two live dashboards, goes to your own Claude artifact store, which is not M365 either.